Think-Pair-Share and Turn-and-Talk are the talk moves Claude is told to put in a math lesson when nothing in the conversation points to the Illustrative Mathematics (IM) curriculum. Terms specific to IM are off limits in such a plan, which rules out Stronger and Clearer Each Time, Compare and Connect and the names of MLRs such as MLR 2 (Collect and Display). The prohibition sits in the "not IM-confirmed" branch of `references/math.md`, part of Anthropic's `k12-lesson-plan-creation` skill.